**I read that close to three quarters of Spotify's pull requests are written by AI. Is that right?**

Yes, as of one particular interview. The introduction to the Office Hours Q&A between Boris Cherny of Anthropic and Niklas Gustavsson, Spotify's Chief Architect and VP of Engineering, put the figure at 73%: that share of pull requests (proposed code changes) at Spotify was AI-authored at the time of the conversation. The same introduction said that anyone at Spotify with an idea could have a working prototype in an hour or two. Both statements describe Spotify when the interview, "Asynchronous coding and the end of the IDE with Spotify," took place.